**Seeing what was most recently put on a destination's workspace list**

Back from two weeks of leave, Tomás, an IT administrator at a university, wants to know which workspaces are now attached to his organization's telemetry destination, and which entry is the newest.

In the Claude API, a telemetry destination has a workspace list, and the List Telemetry Destination Workspaces endpoint reads it:

```
GET /v1/organizations/telemetry_destinations/{destination_id}/workspaces
```

Tomás replaces `{destination_id}` with the ID of the destination he is checking. No workspace ID appears in this path, since the call lists the workspaces on the destination's list instead of acting on a single one. The order answers his second question: the endpoint lists the workspaces newest entry first, so the most recent entry is the one at the top.